Thinking titles don't come in a fixed number per thinking block. With this beta Claude Messages API feature, which streams short status lines while Claude thinks, one block can contain several titles and another can contain none. An application therefore can't count on a title to signal that work has started. It should display its own progress indicator until a title arrives.